Quick, Standard, and Deep are the three review levels in Claude Code Review, and each sets how thorough a pull request review is. Quick makes a lighter pass and is both the fastest and the cheapest. Standard balances depth, speed, and cost, and it is the default. Deep makes the most thorough pass, so it takes the longest and costs the most of the three.